A send-to-user tool is a client-side tool that a developer gives to a long-running, asynchronous Claude Fable 5 agent. It lets the agent surface a message that the user must see exactly as written while the turn continues. Suitable content includes a deliverable such as a generated code snippet or drafted message, a progress update with specific numbers, or a direct reply to a question asked mid-loop.